The `X-RateLimit-*` headers carry rate limit information on every Zoom API response, according to the rate limiting guide in the Zoom plugin for Claude. `X-RateLimit-Category` is `Light`, `Medium`, `Heavy` or `Resource-intensive`. `X-RateLimit-Type` is `QPS` (per-second) or `Daily-limit`. `X-RateLimit-Limit` gives the max requests in the current window, and `X-RateLimit-Remaining` gives the requests remaining. A normal response in the guide looks like this:

```
X-RateLimit-Category: Medium
X-RateLimit-Type: QPS
X-RateLimit-Limit: 60
X-RateLimit-Remaining: 55
```